After finishing the Amazon Bedrock wizard in Claude Code, a systems programmer named Idris opens his shell profile out of habit, ready to paste in export lines so that the configuration survives a new terminal. He also wants to see exactly what the wizard recorded.

The exports are unnecessary. The wizard saves its result to the `env` block of the user settings file, which spares him from exporting environment variables himself. The location of that file depends on one variable. Ordinarily the wizard writes to `~/.claude/settings.json`. When `CLAUDE_CONFIG_DIR` is set, it writes to `$CLAUDE_CONFIG_DIR/settings.json` instead.

Idris has `CLAUDE_CONFIG_DIR` set on his workstation, so the file to inspect is the `settings.json` in that directory, and the part to read is its `env` block. To change his credentials, region, or model pins later, he can run `/setup-bedrock` and reopen the wizard.